Hundreds of salons share one booking platform, each with its own agent notes, and a few weekly memory rebuilds now fail. The developer can't tell whether time, size or the sheer number of stores is to blame.

The rebuilds are dreams in Claude Managed Agents, a research preview on the Claude API. A dream produces a reorganized memory store, and a failed one names its cause in `error.type`:

- `memory_store_org_limit_exceeded`: the organization hit its memory-store cap while the pipeline was provisioning working storage.
- `input_memory_store_too_large`: the input store exceeds the pipeline's size limit.
- `timeout`: the pipeline exceeded its runtime budget.
- `internal_error`: an unclassified pipeline failure.

Logging that value per salon separates an organization-wide cap from a single oversized store. The published list of dream errors is non-exhaustive, so the handler also needs a fallback branch for types it doesn't recognize.